A mobile developer runs builds inside Claude Code's sandbox, and the build contacts the same host many times. He is tired of approving that host every time it connects and wants one approval to be enough.

Claude Code 2.1.191 changed the sandbox network permission dialog, the prompt that asks whether a host is allowed. Before that release it re-prompted on every connection. Now a host allowed with "Yes" is remembered for the rest of the session.

So on 2.1.191 or later he answers "Yes" once for the host, and later connections to it in the same session go ahead without another prompt. The change covers the rest of that session and the hosts he allowed with "Yes".